**The CloudFormation deploy command holds the stack name**

The deploy command you ran for a customer-owned Amazon S3 bucket under Enterprise Frontier Safeguards (EFS, beta) contains the name of its CloudFormation stack: `anthropic-storage-<RoleDigest>`, or `anthropic-storage-<organization ID>` if the setup has fixed role names. Deleting that stack removes Anthropic's access while the bucket and its key are kept. Deploying the template a second time won't restore the access, so contact your Anthropic account team before selecting the bucket for a Claude workspace again.